Self-hosted Claude Managed Agents requires access, and there are two ways to reach it. If you need to request access, contact your Anthropic account team. If you are a member of a Claude Console organization that already has access, sign in to the Claude Console at https://platform.claude.com and switch to that organization.